Every minute a machine stays down, the plant is not producing, and figuring out the fault usually takes a larger share of mean time to repair (MTTR) than the repair does. A technician in that position has five sources of evidence within reach but lacks the time to put any of them together. These two claims are the stated rationale of `breakdown-diagnosis`, a skill in Anthropic's Claude for Manufacturing plugin.